An analytics engineer is about to change a table of orders and needs three things first: to find related tables whose names he doesn't know, to see where the data comes from and what depends on it, and to update the table's catalog entry afterward.

The Atlan plugin for Claude Code covers all three among its core capabilities. Semantic search looks across the Atlan data catalog by meaning, so he can describe a topic. Lineage traversal follows data upstream to its origins and downstream to the assets that use it. Asset metadata updates change what the catalog records about an asset. He asks in plain language, for example "Show me the upstream lineage for the orders_fact table" or "Set the certification status of the payments table to VERIFIED".